Sign-in stalls for an architecture studio's drawing-retrieval agent. The studio's authorization server only answers callers from approved IP addresses, and the OAuth flow never finishes even though staff browsers can load the login page.

With MCP tunnels on Claude Platform (research preview), Anthropic's back end has to reach `/token`, `/register` and the discovery endpoints. A source-IP allowlist that excludes Anthropic blocks those calls, and the flow fails.

One way out is to allowlist Anthropic's egress ranges. A studio that prefers not to can split the traffic: the backend-to-backend calls go through the tunnel, while the browser-facing `/authorize` endpoint remains on the existing public hostname the allowlist already includes. Setting this up takes three steps: add a proxy route for the authorization server, serve discovery metadata with split endpoints, and point the MCP server at the tunnel issuer.